**Q: Is there a proper place for sample arguments in a Claude API tool definition, or only the description text?**

There is: the optional `input_examples` field on a user-defined tool. It holds an array of example input objects that show Claude how to use the tool, and each one must be valid against the tool's `input_schema`.

```json
{
  "name": "get_weather",
  "description": "Get the current weather in a given location",
  "input_schema": {
    "type": "object",
    "properties": {
      "location": {"type": "string"},
      "unit": {"type": "string", "enum": ["celsius", "fahrenheit"]}
    },
    "required": ["location"]
  },
  "input_examples": [{"location": "San Francisco, CA", "unit": "celsius"}]
}
```

Consider it for tools with complex inputs, nested objects or format-sensitive parameters. A clear description still takes priority, so write that first and add examples where the input is tricky.